The header value `webhooks-2026-10-07` goes out in `anthropic-beta` every time the Anthropic Terraform provider's webhook-listing data source is used, with no configuration needed. On top of it come any values from the provider-level `betas`. When further values are needed for this one data source, they go in its own optional `betas` argument, a List of String. The data source that behaves this way is `anthropic_beta_organization_webhooks`.